# RIA Sign Tool Reference: Sending Compared With Managing

The RIA Sign plugin, which lets Claude users send documents for electronic signature over WhatsApp, has twenty tools. They can be sorted into two groups: eight that prepare and send documents, and twelve that manage envelopes, templates and the account. An envelope is a signature request that has been sent out, and a template is a reusable contract.

| Group | Subject | Tools |
|---|---|---|
| Prepare and send | Contracts | `analyze_contract`, `generate_contract` |
| Prepare and send | Uploads | `request_upload_url`, `upload_file` |
| Prepare and send | Sending | `send_document`, `send_contract_text`, `send_structured_contract`, `send_template` |
| Manage | Envelopes | `get_envelope`, `list_envelopes`, `cancel_envelope`, `send_reminder`, `download_signed_pdf` |
| Manage | Templates | `save_template`, `edit_template`, `get_template`, `list_templates` |
| Manage | Account | `list_contacts`, `get_usage`, `upgrade_plan` |

The managing group lines up with the follow-up tasks that RIA Sign supports from Claude. Users can track the status of an envelope, remind signers, cancel an envelope and download the signed PDF. They can also list their contacts, their templates and their usage.

Template tools appear in both groups. Four of them save, edit, get and list templates, while `send_template` sits with the other sending tools. In the opposite direction, `send_reminder` begins with the same verb as the four sending tools but belongs with envelope management.